The latest generation of Voyage AI by MongoDB text embedding models has five members: `voyage-4-large`, `voyage-4`, `voyage-4-lite`, `voyage-code-4`, and `voyage-4-nano`. All five have a context length of 32,000 tokens. They turn text into numerical vectors for measuring semantic similarity, which a Claude application needs from an outside provider because Anthropic has no embedding model. One member is used differently: `voyage-4-nano` is an open-weight model you run yourself, unavailable through the Atlas Embedding and Reranking API.